**Q: Submission format references for drugs in the clinical-trial-protocol skill?**

A: There are two, both in the Submission category of the drug/biologics resource table (Step 2.2 of the skill's research reference, in the anthropics/healthcare GitHub repository). The first is FDA's eCTD format, the electronic Common Technical Document, which the skill lists for electronic submission standards. The second is CTD Organization, guidance on the structure of the CTD. The links given are:

```
https://www.fda.gov/drugs/electronic-regulatory-submission-and-review/electronic-common-technical-document-ectd
https://www.fda.gov/media/71666/download
```

These resources come into play only when the intervention type is "drug" or "biologics".